**Can my model ID be used with MCP servers on a managed agent?**

Twenty model IDs in five families qualify. Haiku has two: claude-haiku-4-5-20251001 and claude-haiku-5-5. Fable has three: claude-fable-5, claude-fable-5-1 and claude-fable-5-2. Sonnet offers claude-sonnet-4-6, claude-sonnet-5, claude-sonnet-5-5 and claude-sonnet-5-6. Mythos offers claude-mythos-preview, claude-mythos-5, claude-mythos-5-1 and claude-mythos-5-2. Opus has seven: claude-opus-4-5-20251101, claude-opus-4-6, claude-opus-4-7, claude-opus-4-8, claude-opus-5, claude-opus-5-5 and claude-opus-5-6. Together they are the supported models of the MCP connector, the beta feature of Claude Managed Agents for reaching Model Context Protocol (MCP) servers.